End-to-end verification of an MCP tunnel deployment on Claude Platform (research preview) means calling an upstream MCP server, one of the servers listed under the proxy's `routes`, from Anthropic's side. For the sample MCP server, the proxy config has this route:

```yaml
routes:
  echo: http://hello-mcp:9000
```

The route key is the subdomain, so the URL to call is `https://echo.<your-tunnel-domain>/mcp`, with your own tunnel's domain filled in.